**Protecting a running tunnel stack when one host gets another install**

Replaced containers and possibly overwritten files are the result of deploying an MCP tunnel install under a name that a running stack on that Docker Compose host already has. In Claude Enterprise, check for this before preparing the deployment directory on a host that you're adding to a tunnel. When a tunnel stack is already running there from a directory called `mcp-tunnel`, the fix is a different install name for the new deployment.